**`expectedIssuer` and `issuer` in MCP client credentials providers**

`expectedIssuer` in the TypeScript providers and `issuer` in the Python providers pin the issuer of the authorization server that provisioned a client's credentials. With this value set, a client built on the official Model Context Protocol (MCP) SDKs refuses to send its credentials to any other authorization server that the MCP server might advertise. In the TypeScript SDK it looks like this:

```typescript
import { ClientCredentialsProvider } from "@modelcontextprotocol/client";

const provider = new ClientCredentialsProvider({
  clientId: "my-service",
  clientSecret: "s3cr3t",
  expectedIssuer: "https://auth.example.com",
});
```